**`sandbox.enabled` plus one more key limits repository sandbox entries**

`sandbox.enabled` set to `true` in managed settings, combined with either `sandbox.network.allowManagedDomainsOnly` set to `true` or `sandbox.allowUnsandboxedCommands` set to `false`, makes Claude Code ignore some entries that loosen Bash sandboxing in a repository's `.claude/settings.json` and `.claude/settings.local.json`. The behavior requires Claude Code v2.1.285 or later.

```json
{
  "sandbox": {
    "enabled": true,
    "allowUnsandboxedCommands": false
  }
}
```

The `--settings` flag is another way to set `allowUnsandboxedCommands` to `false`, unless managed settings set that key to `true`.